**The / menu** in the sidebar of Claude's Microsoft 365 add-ins (Claude for Excel, PowerPoint, Word, and Outlook) shows the skills available to you so that you can select one, for example:

```
/debug
/deck-check
```

The add-ins offer the skills you've enabled in your Claude settings. Using the menu is optional, because Claude also recognizes when a skill applies to a task you describe in ordinary language and uses it automatically.